**Registering Claude Desktop with your identity provider for gateway sign-in**

Gateway single sign-on in Claude Desktop on 3P relies on a desktop app registration at the identity provider: a public client that uses PKCE. Add the redirect URI that matches the sign-in flow chosen in `inferenceGatewayOidcAuthFlow` to that registration. Then copy the registration's OAuth client ID into `clientId`, the one attribute of `inferenceGatewayOidc` marked as required. `inferenceGatewayOidc` is deprecated in favor of `inferenceIdpOidc`, with no end date set.

```json
"inferenceGatewayOidc": {
  "clientId": "<desktop-app-client-id>",
  "issuer": "<issuer>"
}
```